**Claude Code training on consumer plans (Free, Pro, Max, Ultra)**

Anthropic's consumer data training setting lets people on the Free, Pro, Max, and Ultra plans choose whether their data may be used to improve future Claude models. While the setting is on, Anthropic trains new models on data from the account. That coverage extends to Claude Code: work done in Claude Code from a Free, Pro, Max, or Ultra account counts as account data for training whenever the setting is enabled.